Older versions, Claude Code outside the app, and groups that lack the server are three cases to cover when an MCP server's tool takes over web fetch in Claude Desktop on 3P. Listing `WebFetch` in `disabledBuiltinTools` handles them. Hooks and rules should target `WebFetch`, and where a `domain:` deny or ask rule exists, the server's tool has to include `destination_url` in the structured content it returns. All of this accompanies the `replacesBuiltinTools` setting in a `managedMcpServers` entry.

```json
"replacesBuiltinTools": { "WebFetch": "read_url" }
```